**What's the pattern for letting only approved people send messages through my Claude Code channel?**

Use a sender allowlist, and check it before you call `mcp.notification()`, the method that your channel (an MCP server feeding events into a Claude Code session) uses to emit an event. In TypeScript:

```ts
const allowed = new Set(loadAllowlist())  // from your access.json or equivalent

// inside your message handler, before emitting:
if (!allowed.has(message.from.id)) {  // sender, not room
  return  // drop silently
}
await mcp.notification({ ... })
```

`loadAllowlist()` reads the permitted IDs from `access.json` or wherever you keep them. A message from anyone outside the set is dropped silently and never emitted. Test the sender's ID, not the room's. The channels feature is in research preview and, for Team and Enterprise organizations, requires explicit enablement.